A tea importer's sourcing agent should research harvests only on growers' websites, and several growers have web addresses written in Japanese or Chinese characters. The developer copies them straight from the browser into the agent's list of permitted sites.

Those entries break a Managed Agents rule. Web domain restrictions in Managed Agents, in Beta with the `managed-agents-2026-04-01` header, are set through `allowed_domains` or `blocked_domains` on the agent toolset's `web_search` and `web_fetch` entries, and every domain in these lists has to be ASCII. An entry such as `teagarden.example` qualifies, while one containing non-ASCII characters does not.

This requirement sets Managed Agents apart from the Messages API, which accepts Unicode entries, though it recommends against them. Before saving the toolset, the developer checks both tools' lists, leaves only ASCII entries, and keeps each list at 64 domains or fewer.